**Q: I maintain a library that other companies use with their own Claude organizations. How can I tell when a user's organization has banned remote MCP servers, and what should my message suggest?**

Watch for the error code `organization_mcp_servers_disabled`. A Messages API request that includes `mcp_servers` fails with that code when an organization admin has turned off **Allow access to the MCP connector** on the Claude Console's **Capabilities** page. The MCP connector is the beta feature that reaches remote Model Context Protocol (MCP) servers from the Messages API.

Your message can point users to running their own MCP client, which the setting doesn't affect. The Anthropic SDK's client-side MCP helpers convert between MCP types and Claude API types, so MCP tools remain usable that way. The Rust SDK is the exception, since it has no such helpers.